`g_main_loop_run` is the GLib call that the Zoom plugin's Video SDK Linux session-join example names as the fix when SDK callbacks are not firing. According to that example, from the partner-built Zoom plugin in Anthropic's knowledge-work-plugins repository, a GLib main loop is mandatory, because a `while/sleep` loop does not dispatch Zoom Video SDK events. Its `main.cpp` creates and runs the loop after joining the session, with a timeout callback that checks whether the bot should stop:

```cpp
g_loop = g_main_loop_new(NULL, FALSE);
g_timeout_add(100, glib_timeout_callback, delegate);
g_main_loop_run(g_loop);  // Blocks here, SDK events dispatch on this thread
g_main_loop_unref(g_loop);
```